**The "haven't answered" clause in a teardown prompt**

The phrase "everything they shipped last quarter that we haven't answered" belongs in a competitive teardown prompt for Claude Cowork because it asks what still needs a response. It turns the competitors' changelogs into a backlog conversation. That conversation stays separate from the evergreen positioning, which the rest of the teardown addresses.